Roles in self-hosted Claude Managed Agents limit only the requests that a caller makes with their own token. Code that an agent runs can call the server with any credential its sandbox holds. An environment key, for instance, can read events and post tool results in every session in its environment. Run each session in a sandbox of its own and keep the environment key out of that sandbox. The get-started stack and the Kubernetes deployment stack both do this.